A freelance developer named Tomás built a note-taker that wakes up whenever a client's Zoom meeting begins streaming. The client now hosts webinars too, and the note-taker never fires for them.

The Zoom plugin for Claude, in the `anthropics/knowledge-work-plugins` repository, explains the cause in its RTMS lifecycle guide. RTMS is Zoom's flow for streaming live meeting media to a server, and Zoom announces its start with a webhook whose event name depends on the product. Meetings send `meeting.rtms_started`, Webinars send `webinar.rtms_started`, and Video SDK sessions send `session.rtms_started`. A handler that matches only the first name ignores the other two. The plugin's example keeps all three in a list and checks the incoming event against it:

```javascript
const RTMS_EVENTS = ['meeting.rtms_started', 'webinar.rtms_started', 'session.rtms_started'];

if (RTMS_EVENTS.includes(event)) {
  handleRTMSStarted(payload);
}
```